Exactly one is the permitted number of toolsets per server in a request that uses the MCP connector, the beta Messages API feature that connects Claude to remote Model Context Protocol (MCP) servers. A request defining three servers thus needs three `mcp_toolset` entries in `tools`, each naming a different server. Leaving a server uncovered fails validation, as does splitting one server's tool settings across two entries. The API enforces this for each server listed in `mcp_servers`, under the rule "server must have one toolset."